**The CockroachDB plugin for Claude Code: an overview**

The Claude plugin marketplace lists a CockroachDB plugin for Claude Code. The plugin connects Claude Code directly to a user's CockroachDB clusters so that hands-on database work can happen from the coding session. Its listing sums up that work in four activities: exploring schemas, writing SQL, debugging queries and managing clusters.

Tools form the first part of the plugin. It supplies three core MCP (Model Context Protocol) tools: one executes SQL, one lists schemas and one lists tables. With these, a developer can look through the structure of a database, run queries against it and manage its data without leaving the session.

A specialized DBA (database administrator) agent is the second part. According to the listing, this agent has deep knowledge of the internals of CockroachDB's distributed SQL. It is meant for four jobs: diagnosing performance issues, reviewing schema designs, analyzing query plans and planning multi-region deployments.

The third part is a library of structured skills. The plugin ships with 22+ of them, spread across 9 operational domains. Four of those domains are onboarding and migrations, observability and diagnostics, operations and lifecycle, and security and governance.

The three numbers are easy to confuse, so they are worth keeping apart. Three is the count of core MCP tools, 22+ is the count of skills, and 9 is the count of operational domains over which the skills are spread.